The Brisk Teaching connector for Claude, which brings a teacher's classroom toolkit into Claude, provides nine tools. Its Claude marketplace listing names them in this order:

```
create_teaching_resource
create_boost_activity
generate_next_ideas
create_batch_feedback_assignment
list_standards
get_boost_activity
get_teacher_context
finalize_boost_activity
get_teaching_resource
```

Three of the names begin with `create_` and three begin with `get_`. The remaining three are `generate_next_ideas`, `list_standards` and `finalize_boost_activity`.